Two tool calls held for approval in a Claude Managed Agents session can be settled with one `events` request. It makes no difference whether `always_ask` paused them or `auto` did. For each, find the event that triggered the pause (`agent.tool_use`, `agent.mcp_tool_use` or `agent.custom_tool_use`) and copy its `sevt_...` event ID; a `toolu_` ID is the wrong value. That ID goes in `tool_use_id`, and each answer is sent as a `user.tool_confirmation` event.

```json
{ "type": "user.tool_confirmation", "tool_use_id": "sevt_abc123", "result": "allow" }
{ "type": "user.tool_confirmation", "tool_use_id": "sevt_def456", "result": "deny", "deny_message": "Read .env.example instead" }
```